**`evaluated_permission` on an allowed custom tool call**

`evaluated_permission` doesn't change from `ask` once the client allows a custom tool call in Claude Managed Agents (beta). The field, called `evaluatedPermission` in Java and PHP and `EvaluatedPermission` in C# and Go, therefore can't show whether your confirmation was already given. When you answer the calls left over after reconnecting to an async-tools session, run a custom tool call that you allowed earlier and return its custom tool result. Send no additional confirmation.